**Adding Slack to an agent that already talks to Linear**

A Claude Managed Agents agent with a working Linear MCP server gains a second MCP server for Slack. The Linear credential does not carry over, since every declared server needs a credential of its own. A new vault is optional: the existing one can hold the Slack secret, and `vaults.create()` is there if a fresh vault is wanted. The secret itself is stored by calling `vaults.credentials.create()`, after which it is write-only and cannot be retrieved.